**Q: I'm debugging one failing renderer test in the claude-quickstarts Browser Use Demo. I believe pytest lets me narrow a run down to one class or even one method with double colons. Does that work here?**

It does. The test README for Anthropic's Browser Use Demo shows three levels of selection. A single file is run by passing its path:

```bash
pytest tests/test_message_renderer.py -v
```

A class is selected by appending `::` and the class name, and a method by appending a second `::` and the method name:

```bash
pytest tests/test_message_renderer.py::TestMessageRenderer -v
pytest tests/test_message_renderer.py::TestRenderMethod::test_render_string_message -v
```

The first of these two commands runs the `TestMessageRenderer` class. The second runs only `test_render_string_message`, which belongs to the `TestRenderMethod` class.